**My family is overseas and I'd like to research charities there. I was under the impression that Claude's Benevity connector only lists organizations close to home. True?**

That impression is mistaken. The Benevity database that Claude reaches through the Benevity connector includes nonprofit organizations worldwide, so international organizations are in it along with local ones. Claude can search by cause, location, or keyword, which means you can name the place you are interested in as part of your request. Profiles include each organization's geographic focus, alongside its mission statement and program descriptions. Access comes with the paid Claude plans: Pro, Max, Ultra, Team, or Enterprise.